Conductor, Cresta's natural language agent builder built on the Claude Agent SDK, began as an internal tool. Its first job was to help Cresta's own forward-deployed team learn three things: which development tasks could become repeatable, where context mattered most, and what builders needed to inspect along the way. According to Anthropic's October 5, 2026 article on Cresta, success in that internal work gave the team the confidence to bring the same capabilities to customers and partners.